**`reach` on long-stored plugin versions**

`reach` deserves caution on older plugin versions in the Claude Enterprise Plugins API. The field summarizes how far a version extends on members' machines and beyond, and the server normally works it out when the version is stored, using the rules of that time. An old value can thus understate what the version does. A version stored before components were recorded can show `null`, which should be handled as unclassified and never as `contained`.